**Meaning of `max_uses_exceeded` in a fetch result**

*Got `max_uses_exceeded` back from Claude's web fetch tool on the Messages API. Only one page actually loaded. Bug?*

Probably not. That error code shows up in a `web_fetch_tool_result` when Claude calls web fetch directly more often in a turn than the tool's `max_uses` value permits. The count covers attempts, so a failed fetch uses up the allowance just as a successful one does. Take this definition:

```json
{"type": "web_fetch_20250910", "name": "web_fetch", "max_uses": 2}
```

One failed fetch plus one successful fetch reaches the limit of two, and a third direct call in that turn produces the error. The code applies to direct calls. If Claude exceeds the limit while fetching from code execution, the code execution run ends with an error instead.